**Passing CLI flags to Claude Code in a GitHub Actions step**

Setting the allowed tools, or passing another command-line flag to Claude Code from a workflow, is done through one input. Several flags can be written as a YAML `|` block with a line for each flag:

```yaml
uses: anthropics/claude-code-base-action@beta
with:
  prompt: "Create a database schema"
  claude_args: |
    --append-system-prompt "After writing code, be sure to code review yourself."
    --allowedTools "Bash(git:*),Read,Glob,Grep"
  anthropic_api_key: ${{ secrets.ANTHROPIC_API_KEY }}
```

A lone flag fits on one line, as in `claude_args: '--allowedTools "Bash(git:*),Read,Glob,Grep"'`. The input is called `claude_args` and belongs to the Claude Code Base Action.